# How to scope a large change with plan mode in Claude Code

Use this procedure when a task in Claude Code will touch more than a couple of files. Plan mode lets you agree on an approach with Claude before the edits begin, so a misunderstanding shows up in a plan and not in a twelve-file diff.

**1. Enter plan mode.** Press Shift+Tab twice. The shortcut cycles through modes: the first press puts you in acceptEdits mode, and the second brings you to plan mode. If you stop after one press, you are not in plan mode yet.

**2. Request a plan and nothing more.** Describe the task and say that no files should change:

```text
Plan how you'd add rate limiting to the public API. Don't change anything yet.
```

**3. Read the plan and adjust it in conversation.** Check whether Claude understood the task the way you meant it, and talk through anything that needs to change.

**4. Switch modes and start on the first step.** Once the plan is right, leave plan mode and ask for one piece of it:

```text
do step 1
```

**5. Correct the result in place.** When an answer misses, you do not have to restate the whole request in new words as you would with a search engine. Name the problem the way you would to a colleague:

```text
That changes the public API; keep the signature the same.
```

Claude adjusts that one point and leaves the rest of its work as it was.